**Q: Does the Roboflow plugin for Claude have anything for uploading pictures, or for asynchronous tasks?**

Its listing in the Claude marketplace includes a tool named for each: `image_upload` and `async_tasks_get`. The two appear alongside the plugin's other tool groups. Those groups are the agent tools (such as `agent_chat`), the annotation tools (such as `annotations_save`), the auto-labeling tools (`autolabel_start` and `autolabel_job_get`) and the device tools (such as `devices_list`). The Roboflow plugin connects an AI agent such as Claude to Roboflow, and the listing says that the agent then gains Roboflow tools and skills for computer vision work, including managing datasets, training models and running inference.